Shell scripts and terminal sessions can get an accurate Claude token count by naming a model and a message on the command line. The model ID goes after `--model`, and it has to be the one that inference will use. The message goes after `--message`. Both flags belong to the `ant` CLI command `ant messages count-tokens`, shown here counting a file named `prompt.txt` against `claude-opus-5-6` and selecting the `input_tokens` value:

```sh
ant messages count-tokens --model claude-opus-5-6 \
  --message '{role: user, content: "@./prompt.txt"}' \
  --transform input_tokens -r
```